**Why Workforce Identity sign-in needs a public client**

No client secret leaves Claude Desktop on 3P during in-app Workforce Identity sign-in, the flow that lets users reach Google Cloud's Agent Platform (formerly Vertex AI) with a corporate identity. The redirect arrives at `http://127.0.0.1:<port>/callback`, on a port that the operating system chooses at every sign-in when no fixed port is configured. Since there is no secret to authenticate the client with, what you register in your identity provider is a native, public OAuth client (no client authentication) with PKCE required.